Analyzing the blast radius of a deployment, checking downstream dependencies and planning coordination across teams are handled by a single specialist in the Rootly plugin for Claude, an incident management plugin whose listing names preventing incidents before deploy among its aims. The specialist responsible for this deployment safety work is called `deploy-guardian`.